**I'm writing types for the response of the endpoint that lists RBAC groups with Claude Code managed settings. What does the body look like?**

`GET /v1/organizations/claude_code/managed_settings/rbac_groups` (beta, Claude Enterprise organizations only) returns two top-level fields: `data`, an array of `BetaClaudeCodeRBACGroupManagedSettingsSummary` objects, and `next_page`, a pagination token that is a string or null. Every summary has five fields: `type`, fixed at `claude_code_rbac_group_managed_settings_summary`; `rbac_group_id`, which begins with `rbac_group_`; the `rbac_group_status` object; and the RFC 3339 timestamps `created_at` and `updated_at`.

```json
{
  "data": [
    {
      "created_at": "2019-12-27T18:11:19.117Z",
      "rbac_group_id": "rbac_group_012rppKaSVsmTo6NqRDXQXNF",
      "rbac_group_status": {
        "type": "active"
      },
      "type": "claude_code_rbac_group_managed_settings_summary",
      "updated_at": "2019-12-27T18:11:19.117Z"
    }
  ],
  "next_page": "next_page"
}
```